**First step when Claude Code's sandbox won't start or stops working**

The sandbox that confines Claude's shell commands in Claude Code, called Bash sandboxing, sometimes fails at launch, and it can also quit working after a session is already under way. Several error-specific fixes exist for these cases. If you're on Linux or WSL2, one step comes ahead of all of them: install the `bubblewrap` package and the `socat` package.